Automatic detection of bugs, outages and unusual activity, without the user configuring any monitors, is a capability claimed in the Claude marketplace listing for Sazabi. As that listing describes the process, logs and traces are ingested from across the user's stack, problems are spotted in them automatically, and those problems are then investigated until the root cause is found. The platform doing this work, Sazabi, is billed as AI-native observability and security.